The Meridian AI plugin for Claude, which queries Meridian data such as deals, companies and documents, lists 13 tools in the Claude marketplace. They are get_report_data, list_filter_attributes, search_companies, search_deals, search_document_content, search_documents, search_emails, search_interactions, search_meetings, search_notes, search_people, search_reports and whoami.